Priya leads a platform team that keeps its in-house plugins in a git repository. New hires used to get a chat message with the repository link, and they often didn't know where to look afterwards or whether they were seeing the latest list.

Her company runs Claude Desktop as a third-party (3P) deployment, and v1.17377.1 (2026-06-30) gave such deployments the `allowedPluginMarketplaces` managed configuration key. An administrator configured git repositories in that key, and they appeared in the plugin Directory under the Organization tab. The same release made admin-configured marketplaces refresh automatically when their source repository updated.

Priya therefore asked the administrator to add the team's repository to `allowedPluginMarketplaces`, and told new hires to open the Directory's Organization tab. Changes pushed to the repository then reached that tab through the automatic refresh. The notes for v1.18286.0 (2026-07-02) labeled the key beta.